**Q: I'm working on internal code in the Anthropic TypeScript SDK and it really seems to need a module that works only on Node. What are my options?**

CLAUDE.md, the contributor guide in the anthropics/anthropic-sdk-typescript repository, says Node-only modules are best imported by the user and passed into the SDK. SDK-internal code doesn't import them, statically or dynamically. If an internal reference can't be avoided, go through `src/internal/node.ts` with a lazy import, and shim the module in the package.json `browser` field. The shim is a file named `<name>.browser.ts` with the same exports as the module it replaces, and those exports throw when they're used.